**Steering a smart report toward your own questions**

*I assumed Claude Enterprise smart reports were a fixed format. Is there any way to have one address what my department actually cares about?*

They aren't fixed. Before you run a smart report, you can pick a template, either a pre-built one or one you saved earlier, and it steers Claude's analysis toward that template's questions. You can then edit the questions to match your specific requirements. When you add custom questions, the finished report answers them in a section of their own, alongside the sessions that informed each answer. One limit applies: you can't ask about restricted topics, a category that includes personal conversations. Make these choices while setting up the report, before it runs.